Kwame keeps his Claude Code plugin's agents in a folder named `custom-agents` and pointed the manifest at the whole folder, the way he did for his skills. The skills setting is accepted, but the agents setting isn't.

The two fields have opposite rules. In `plugin.json`, the path-only fields `agents`, `skills`, `outputStyles`, `workflows`, and `experimental.themes` each take one path or an array of paths. Entries in `agents` must be `.md` files, and entries in `skills` must be directories. The remaining three accept either a directory or a file.

```json
{
  "agents": ["./custom-agents/reviewer.md", "./custom-agents/tester.md"],
  "skills": ["./extra-skills/", "."],
  "outputStyles": "./styles/"
}
```

Kwame's fix is to list each agent file by name, as above. Paths are relative to the plugin root, and `"."` under `skills` names the plugin root itself.